A client that creates Workspaces through the Claude API has two kinds of failure to handle. The first kind is the general HTTP errors that any method may return. The second kind is specific to the beta Create Workspace call (`POST /v1/organizations/workspaces`) and identifies the cause with a code, for example `user_profile_not_found`. To read that code, open the response body, go to `error`, then to `details`, and take the value stored under `error.details.error_code`.